**Q: I saw something called Descrybe Legal Engine in the Claude marketplace. What is it, and which country's law does it cover?**

Descrybe Legal Engine is a plugin listed in the Claude marketplace, and it is aimed at U.S. primary law. Its tagline reads "Ground your work in clean, structured U.S. primary law." The piece that does the work is the Descrybe Connector, which gives Claude access to legal research tools. According to the listing, those tools cover analyzing a research question, searching cases, statutes and regulations, retrieving summaries, PDFs and opinion passages, checking how a case has been treated, finding citing cases, and verifying quoted language against known cases.